The Owner of a publishing company's Claude Enterprise organization receives a URL from an engineer and a request to make the manuscript database usable in chat. The database's MCP server is reachable through an MCP tunnel, and Anthropic can reach its OAuth authorization server directly.

A custom connector does this, and the Owner adds it in claude.ai:

1. Open **Organization settings > Connectors** and click **Add** or **Add connector**.
2. Pick the custom connector option. When the dialog asks for a type, the answer is **Web**.
3. Enter the connector URL, then check the name or type one.
4. Choose the authentication settings that the engineer specified.
5. Keep **Tunnel OAuth configuration** switched off and click **Add**.

A second MCP server behind the tunnel would need a custom connector of its own.